Planning a bulk update of per-user overrides for a Claude Enterprise organization means budgeting calls against a ceiling of 60 per minute. Spreading work across different routes adds no capacity, because the eight spend limit and increase request endpoints of the Spend Limits API share that single per-organization ceiling. Any request beyond it is answered with 429 Too Many Requests.